An empty entry in a project tag filter selects usage that has no value for that tag in the Usage and Cost Analytics API (beta header `analytics-usage-cost-2026-08-24`):

```text
tags[claude_project][cost_code][]=
```

With the SDK or the `ant` CLI, the equivalent is an empty string as the value. If the organization hasn't created the key, the empty entry matches all usage, and a value on that key matches nothing.